**The ID you see in Slack isn't the one an import takes**

A Slack ID such as `C0123456789` or `T01ABCD2EFG` is right in two places in Claude Tag's Terraform configuration: the `slack` attribute of a channel resource and `find_one_by` on the workspace data source. Imports, and the `id` of a workspace resource, expect identifiers from Claude Tag itself, which is in beta for Claude Enterprise organizations. For a channel import, that identifier starts with `slch_`. For a workspace, it starts with `slws_`.